**How to inspect the changes from a Claude Code run you didn't watch**

These steps apply when Claude Code has worked unsupervised and announced that the task is complete.

1. **Set the summary aside.** Claude's account of what it did is not the starting point. The diff, meaning the actual set of changes to your files, comes first.

2. **Run the review command in Claude Code.** It walks through the changes and flags issues.

   ```
   /code-review
   ```

3. **Read the diff yourself.** The command does not replace your own eyes.

   ```
   git diff
   ```

4. **Read in a deliberate order.** Begin with the files that were part of the plan. After those, look for anything changed outside the plan.

5. **Ask for a cold second opinion if the work matters.** Open a fresh session or a sub-agent and have it review the changed code with no memory of how that code was built. This is the same sub-agent code review you would run before a pull request, pointed at the unsupervised run.

The order of the first steps guards against a particular trap. A summary can be tidy and read perfectly well while the run touched a file you never expected it to touch. The summary won't tell you about that file, and the diff will. For example, a write-up may accurately describe a fix to a date parser while `git diff` also shows an edit to a build script. A clean write-up is not proof of clean code.